A pull request for a hotel concierge bot on the Claude API is stuck on one comment. The author added a lookup table that turns short codes from Anthropic's activity records into plain sentences, and the reviewer can't tell what the entry beginning with "csae" should say.

The table maps the reason codes of Access Transparency, the feature that shows eligible customers when Anthropic personnel view their content or when Anthropic preserves it. `csae_report` means that content was preserved as evidence for a child safety (CSAE) report. It describes a preservation, meaning content kept beyond the standard retention window, whereas `safety_review` and `incident_response` describe views.

Preservations are written to the Compliance API Activity Feed as `cmek_preserve` events, which carry the same `reason_code` field as access events. The author's entry becomes "Preserved as evidence for a child safety report."